**Whether earlier thinking blocks stay after an unrecognized error**

Which attempt succeeds decides what Claude Code sends next through an LLM gateway. After a `400` or `422` that it can't identify, on a request holding `thinking` or `redacted_thinking` blocks from past turns, success on an identical resend means the blocks remain in subsequent requests. Failure there, followed by success once the blocks are stripped, means subsequent requests go without them. Those two attempts are the unchanged retry and the retry without earlier thinking.